**Putting a time limit on a group of callbacks**

A backend developer at a travel agency has two slow functions that run on agent events, and he wrapped each one in a hand-written timer. The TypeScript Agent SDK already has a place for that limit. Hooks, which are callbacks tied to agent events, are configured with a `HookCallbackMatcher` object:

```typescript
interface HookCallbackMatcher {
  matcher?: string;
  hooks: HookCallback[];
  timeout?: number;
  onFailure?: "continue" | "block";
}
```

Only `hooks`, the array of `HookCallback` functions, is required. The `matcher` string, `timeout` and `onFailure` are optional. `timeout` is measured in seconds, not milliseconds, and it applies to all hooks in that matcher. With his callbacks `logBooking` and `checkDates`, a 30-second limit looks like this:

```typescript
const config: HookCallbackMatcher = {
  hooks: [logBooking, checkDates],
  timeout: 30,
};
```

Setting `onFailure` to `"block"` blocks the action when a callback fails.